The owner of a small architecture practice on the Team plan has three Slack workspaces connected to Claude. She wants to pause channel replies in all of them over the holidays without visiting each workspace's settings.

On the Team plan, Claude Tag (the product that runs `@Claude` in Slack) has one switch for this: **Respond in channels**, at the top of the **General** tab at **Claude's access > Channels > Slack**. It turns Claude on or off in the channels of every connected Slack workspace. She turns it off before the break and on afterward.

The switch doesn't override a workspace that was turned off on its own, so such a workspace stays off when she turns it back on. Some Team organizations, whose Slack configuration can't be expressed as one on-or-off choice, see **Respond in all channels** there instead.